**Q: Are custom roles in Claude Enterprise only feature on/off switches? I was hoping to limit which models and connectors a group gets, and let finance handle billing.**

They cover more than features. Besides capabilities such as Chat or Claude Code, custom roles govern three other areas, each configured on its own tab in the role editor:

- **Permissions** holds admin permissions, which give members access to administrative areas such as billing, identity, or privacy without making them Owners.
- **Connectors** controls the connectors your organization has added, such as Slack or Google Drive.
- **Models** controls model access.

Open the editor from Organization settings > Roles. Owners, Primary Owners, and custom roles with Identity & Access set to "Can manage" can manage roles there.